**Working in a desktop window rather than a terminal**

Hana is a designer who edits front-end code a few times a week. Her company pays for Claude through its AWS account, and the engineers configure everything with shell variables. Hana would rather work in the desktop application, and she asks the IT administrator whether the company's AWS arrangement rules that out.

It doesn't. Claude Platform on AWS, the Anthropic-operated Claude API with AWS authentication, IAM access control, and AWS Marketplace billing, can also be used in the **Code** tab of the Claude Desktop app. The route is a deployment of Claude Desktop on 3P with Claude Platform on AWS, which has its own setup guide, "Deploy Claude Desktop on 3P with Claude Platform on AWS". The administrator follows that guide for Hana's desktop app, keeping in mind that some Claude Code features are unavailable or work differently on this provider.